Visitors to a history museum ask an audio-guide app about exhibits. The app stores passages from Claude's past answers, source references included, and later feeds them back as search material for new questions. On Claude API version `2026-10-21`, these requests come back as 400 errors.

The stored references are the problem. Under `2026-10-21`, the Messages API refuses a `text` block with a non-empty `citations` array in a `user` message, and that rule includes text inside `search_result` blocks. The app has to strip `citations` from those blocks before sending them.

Two similar-looking things remain valid. Claude's earlier replies can be sent back as `assistant` messages with the citations on their `text` blocks intact. Documents and search results can also keep this setting:

```json
"citations": {"enabled": true}
```